**I'm new to handling our lab's billing. We moved from an annual Claude Team plan to the discounted scientist pricing mid-year and now have a credit. How do I redeem it?**

There's nothing to redeem. When the Claude Team plan for scientists discount is applied partway through an annual Team term, the unused prepaid portion becomes a credit on the workspace's billing account, and that credit is applied automatically to your future monthly invoices. This continues until the balance is used up. For example, if your group has Premium seats at $15 per user per month, those monthly invoices draw down the credit. A workspace with only $0 Standard seats generates no charges, so its credit stays on the account until one occurs.